# Questions and answers: multi-model conversations and Claude's preserved thinking

Preserved thinking on the Claude API replays earlier `thinking` blocks. A prefix check confirms that what came before each block is unchanged; failing it is a prefix break.

**Our system prompt names the model that answered last. The downgrade turn showed no prefix break, so is it safe?**

No. On a downgrade from Claude Fable 5.1 to an older model that cannot read its blocks, the older model's turn reports just the model drop. A prompt or tool list that was re-rendered and stays that way is caught on the first Fable 5.1 turn after the switch, as `system_rerendered`, `tool_set_changed` or `tool_schema_changed`. A fallback banner left in `system` fails the same way.

**How do we guarantee that every turn uses the earlier reasoning?**

Hold the conversation on the model that produced the blocks and pick a different model only when a new conversation begins. If certain turns must go to an older model, plan for them to lack the newer model's reasoning.

**We switch models between tool calls. Where do model-specific instructions belong?**

Write them into the top-level `system` prompt that the models share, each set labeled with its model. Appended `role: "system"` messages are the usual channel, but Claude Sonnet 5.5 can ignore them inside a tool loop.

**One model on our route, Claude Sonnet 5, does not accept `role: "system"` messages. Should we delete them?**

Not from storage. Exclude them from Sonnet 5's requests only, and express the instructions and tools still in effect through that request's top-level `system` and `tools`. Once the route reaches a model that accepts those messages, send it the complete history again.